**Getting web dashboard metrics into a briefing**

Team metrics that live on a web dashboard can sit in the same briefing as Slack threads and Notion tasks. Given the dashboard's URL in the prompt, Claude brings the page up in a new browser tab and takes the numbers and their context straight from it. In Cowork, Claude's workspace for connected tools, the piece that makes this possible is the Claude in Chrome connector.